A small game studio keeps a repository of internal helper scripts. Tomás, an Owner on the studio's Claude Team account, wants automated feedback on those scripts to come back as fast as possible and to spend as little as he can on it. He accepts a less searching check for this kind of code.

The Quick review level in Claude's Code Review fits what he is after. Review levels control how thorough Code Review is, and there are three of them: Quick, Standard and Deep. Anthropic describes Quick as "a lighter pass that's the fastest and costs the least." The trade is depth, because Quick looks less thoroughly than the other two. Since Standard is the default, Tomás has to pick Quick himself, which he does for the scripts repository from the Review level menu in Code Review admin settings.